Thirty minutes and two pods are the default lifecycle values when Claude Managed Agents (beta) sessions run under Anthropic's Helm chart for Kubernetes, `cma-sandboxes`. After half an hour without activity, a session's pod is stopped. Meanwhile, on any cluster other than Google Kubernetes Engine, a pair of pods waits for sessions that haven't started yet. The idle period comes from `sandbox.idleTimeout`, and the count of waiting pods, known as the warm pool, comes from `sandbox.warmPoolSize`.